**My role is scoped to a single workspace ARN on Claude Platform on AWS, and I'm switching it from SigV4 to an API key. Can I just add the API key permission to the existing statement's action list?**

That won't grant it. Authenticating with an API key requires `CallWithBearerToken`, a route-less IAM action, meaning no API route maps to it. It doesn't bind to a workspace ARN, so a statement whose `Resource` is your workspace can't confer it. Give it its own statement:

```json
{
  "Effect": "Allow",
  "Action": "aws-external-anthropic:CallWithBearerToken",
  "Resource": "*"
}
```

Keep the workspace-scoped statement beside it for the remaining actions. Roles that authenticate only with AWS SigV4 can leave this extra statement out.